**Code review: token totals that count some tokens twice (TypeScript Agent SDK)**

The submitted helper summarizes a `ModelUsage` entry, the per-model statistics object found in the TypeScript Agent SDK's result messages.

```typescript
function summarize(m: ModelUsage) {
  return {
    output: m.outputTokens + (m.thinkingTokens ?? 0),
    cacheWrites:
      (m.cacheCreationEphemeral5mInputTokens ?? 0) +
      (m.cacheCreationEphemeral1hInputTokens ?? 0),
  };
}
```

**Comment on `output`.** The addition inflates the result. `thinkingTokens` counts the thinking tokens the model generated, and `outputTokens` already contains them. The field also needs Agent SDK v0.3.257 or later and stays absent until a turn runs on a Claude Code version that records it. A session that started on an earlier version and was resumed shows only a partial count.

**Comment on `cacheWrites`.** The two ephemeral fields, available from Agent SDK v0.3.311, count cache-write tokens with 5-minute and 1-hour lifetimes. Their sum is not the total. `cacheCreationInputTokens` includes both counts and can be larger than the two added together.

Suggested fix:

```typescript
function summarize(m: ModelUsage) {
  return {
    output: m.outputTokens,
    thinking: m.thinkingTokens,
    cacheWrites: m.cacheCreationInputTokens,
  };
}
```

**Note for the follow-up change.** The snake_case `Usage` type follows the same rule. Its `output_tokens_details` field (TypeScript SDK v0.3.228 or later, which bundles Claude Code v2.1.228) splits billed output by category and currently has one member, `thinking_tokens`. That number counts output tokens spent on internal reasoning, thinking-block delimiters included. It serves observability and not billing. `output_tokens` remains the authoritative total, and subtracting `thinking_tokens` from it only approximates the non-reasoning output.